Building a video from two reference images with Seedance 2.0 means calling `quickdesign video generate --provider seedance` in @quickdesign/cli, passing `--reference-image` once per image and naming them `@Image1` and `@Image2` in the prompt. Options such as `--aspect-ratio 9:16 --duration 5 --wait -o <file>` complete the call. A still image saved to disk comes from the QuickDesign CLI's image command instead:

```bash
quickdesign image generate \
  --prompt "studio photo of a silver bracelet on white background" \
  --model nano-banana-2 --wait -o ./bracelet.jpg
```